Accepting a fixed thinking budget (extended thinking, set with `budget_tokens`) while also offering adaptive thinking and effort is a combination found on three Claude Platform models. Two of them, Claude Sonnet 4.6 and Claude Opus 4.6, carry a deprecated mark on their extended thinking support. The third model with all three capabilities is Claude Mythos Preview.